A logistics company's platform team names its cloud resources in a house style such as `Fleet_Tracker Prod`. The team tries to reuse that style while setting up its route-planning service to reach the Claude API with tokens from its own identity provider, and the name does not pass validation.

That setup is Workload Identity Federation (WIF), in which a workload exchanges a JWT from its identity provider for a short-lived Anthropic access token. WIF's federation issuers, federation rules and service accounts all share one naming constraint. The `name` must match `^[a-z0-9-]+$` and be 1 to 255 characters long.

The pattern admits lowercase letters, digits and hyphens only. `Fleet_Tracker Prod` fails on three counts: the capital letters, the underscore and the space. A name such as `fleet-tracker-prod` passes. An empty name fails as well, because the minimum length is one character.